`messages` has three entries when a Claude Messages API request uses progress updates (notes between tool calls; beta `thinking-display-updates-2026-08-18`) and returns a first tool result. They are the user's question, Claude's first response sent back whole, and a user turn with a `tool_result` block whose `tool_use_id` is the call's ID. In this Python example for `claude-opus-5-5`, any thinking blocks from the response belong in the assistant turn with the `tool_use` block:

```python
tool_use_id = "toolu_01D7FLrfh4GYq7yT1ULFeyMV"

messages = [
    {"role": "user", "content": "Logins fail after an hour. Find out why."},
    {
        "role": "assistant",
        "content": [
            {
                "type": "tool_use",
                "id": tool_use_id,
                "name": "read_file",
                "input": {"path": "auth.py"},
            }
        ],
    },
    {
        "role": "user",
        "content": [
            {
                "type": "tool_result",
                "tool_use_id": tool_use_id,
                "content": "from session import retry  # tokens last 3600s",
            }
        ],
    },
]
```